Something prints a friendly line of text before Hannah's script delivers its verdict. She is a data engineer, and she assumed Claude Code would skip the greeting and find the JSON underneath. Her script's output looks like this:

```text
Shell ready on arm64
{"decision": "block", "reason": "Not allowed"}
```

The block never happens. Her script is a Claude Code hook, a user-defined shell command that Claude Code runs at a set point in its lifecycle. Unless a hook is async, Claude Code reads output that doesn't start with `{` as plain text, so the JSON on the second line is ignored. Because the hook exited 0, the transcript shows no error either, which makes the failure easy to miss.

Hannah needs the JSON to be the first thing on stdout. The usual culprit is an unconditional `echo` in the shell profile, which she can restrict to interactive shells.